**Q: Claude is behaving oddly in one Slack channel since a teammate edited our Claude Tag setup. Where do I even start looking?**

Start with two lookups, because they answer different questions. First, read what applies in that channel through the Claude Tag API (in beta, for Claude Enterprise organizations only). This shows each setting together with where it comes from, so you can trace an unexpected value to its origin.

Second, look at the Claude Tag Activity Feed events. They show which settings a change touched, which lets you see what your teammate's edit affected. One lookup describes the channel's current state and the other describes the change, so compare the settings named in the events with the ones that apply in the channel.